The `skills` array of an agent is one way to use Agent Skills with Managed Agents on Claude Platform. Agent Skills are packages of instructions, metadata and optional resources that Claude uses when relevant, and attaching them in that array makes them available to the agent. Managed Agents also supports a second route: loading skills from a GitHub repository that is mounted on the session.